# How to set up Claude for Teachers for a school or district

Anthropic has offered Claude for Teachers to U.S. K-12 schools and districts since August 28, 2026. An administrator at the school or district carries out the setup.

## Steps

1. Get verified as a school or district administrator.
2. Accept the K-12 terms and the student data privacy agreement.
3. Connect the organization's email domain and its single sign-on.

## What happens to teachers who already signed up

Some teachers may have verified for Claude for Teachers on their own before the district enrolled. Those who verified on the school or district's domain move into the centrally managed account. Anthropic calls this mechanism domain capture.

## What staff receive

After setup, educators and school staff have free access to Claude for Teachers. The access covers Claude's capabilities for K-12 educators, including:

- teaching skills
- state standards and the high-quality curricula beneath them
- connections to the K-12 tools that teachers already use

## What administrators do afterward

Account management belongs to the school or district administrators. They add staff and remove staff, they set policies, and they can see adoption across schools. A qualified school or district also receives Anthropic's suite of Enterprise features, such as role-based access control and single sign-on.